**Q: When my memory delete goes through, do I just get an empty response, or is there something to parse?**

There is a body to parse. A successful call to the Claude API's beta Delete a Memory endpoint answers with HTTP 200 and a confirmation object named `BetaManagedAgentsDeletedMemory`, shown here with placeholder IDs:

```json
{
  "id": "id",
  "memory_id": "memory_id",
  "type": "memory_deleted"
}
```

The `type` field has the value `"memory_deleted"`. In `memory_id` you get the `mem_...` ID of the memory that was deleted. The `id` field carries that ID too, but it is deprecated, so read `memory_id`.